`response_patterns.md` is a reference file that belongs to the speed-to-lead skill in Anthropic's Small Business plugin. It sits at `small-business/skills/speed-to-lead/reference/response_patterns.md` in the anthropics/knowledge-work-plugins GitHub repository. The file defines how a reply to an inbound lead should be structured for each of four buckets, or lead categories: Qualified, Hot, Unclear and Out of scope. It also specifies the format of the digest, the summary the business owner receives from scheduled runs.